**A conversation about a channel that vanished from Claude Tag**

*Two engineers at a Claude Enterprise organization are reading the Activity Feed. Their scripts use the beta Claude Tag API.*

**Mina:** I have a `ccr_agent_deleted` event, so a Slack channel or workspace was removed. All I can see is an `agent_id` starting with `cagt_`.

**Dev:** That's the agent ID, and you won't find it in any Claude Tag API response. Search the feed for `ccr_agent_slack_binding_created` with the same `agent_id`. It's recorded when the channel or workspace is set up and tied to its Slack IDs.

**Mina:** Found it. Both `slack_team_id` and `slack_channel_id` have values.

**Dev:** Then it's a channel, because the channel field is empty for a workspace. The match depended on the feed having recorded that event, which isn't guaranteed.

**Mina:** Now the history. Filtering on `agent_id` gives me `ccr_agent_created` for the setup and three `ccr_agent_updated` events for setting changes. No Bundles were ever attached?

**Dev:** Your filter missed them. `ccr_agent_proxy_profile_bound` and `ccr_agent_proxy_profile_unbound` keep the agent ID in `scope_id`. Only the created, updated, deleted, and binding events put it in `agent_id`.

**Mina:** With `scope_id` I get two bound events and no unbound ones. Are those Bundles still attached to a removed channel?

**Dev:** No. Removing a channel detaches its Bundles, and the feed doesn't write an event for each one. Read your `ccr_agent_deleted` event as the detachment of both.